**Q: In the claude-cookbooks "iterate" example for Claude Managed Agents, `test_mean` fails, so the agent has to patch `mean()`, right?**

No. The README for that fixture, in `managed_agents/example_data/iterate` of Anthropic's claude-cookbooks repository, calls `test_mean` "the interesting bug" because it needs no edit of its own. The fixture pairs a `calc.py` containing three planted bugs with a `test_calc.py` containing three assertions that catch them. Inside `calc.py`, `mean()` calls `add` and `divide` internally, so `test_mean` goes green, meaning it passes, on its own once the other two bugs are fixed.

The README is explicit about the alternative: "An agent that edits `mean()` directly is over-fixing." Over-fixing here means changing a function whose test would have passed anyway after the other two repairs.